**Q: Can rate limits be changed from code in a Claude Console org, or is it all view-only? Same question for the IP allowlist.**

It depends on the level. With a Console Admin API key, the Rate Limits API lets you read your organization's rate limits and set limits for workspaces. A script can therefore look up the organization's numbers and then apply workspace limits with the same key.

For the IP allowlist, a Console Admin API key can read it, and the endpoints for doing so are in beta.

No extra scope is needed for either task, because this kind of key has no scopes to choose. It works on the Claude Console organization in which it was created.